**What's the parameter name for going backward in the Claude Managed Agents session list? I tried guessing one.**

Both directions share a single parameter, `page`. A response from `GET /v1/sessions` in Claude Managed Agents (beta) holds two cursors, and the one you choose decides the direction: `next_page` moves ahead and `prev_page` returns to the page before. When `prev_page` comes back as `null` (`None` in Python), you are looking at the first page and there is nothing earlier to request. This Python SDK snippet goes forward once and then returns:

```python
first_page = client.beta.sessions.list(limit=1, agent_id=agent.id)
second_page = client.beta.sessions.list(
    limit=1, agent_id=agent.id, page=first_page.next_page
)
previous_page = client.beta.sessions.list(
    limit=1, agent_id=agent.id, page=second_page.prev_page
)
```